**Showing the board that security is getting faster**

Daniel, a VP of security, is asked each quarter whether his program is improving. Counts of open alerts go up and down and persuade no one. He wants a few measures he can follow over time, and a plan for the coming month.

Anthropic's workshop "Cyber at the Frontier, Level 1: Defend at the Speed of AI" sends attendees away with 30-day next steps and three numbers to track:

- time from finding to a fix running in production
- people-minutes per fix
- findings closed with proof

The first measures speed up to the point where the fix is live, the second measures human effort, and the third counts closures backed by proof. Speed is the workshop's theme, since Anthropic says the gap between a public patch and a working attack has dropped from weeks to hours.